**Q: Plugin MCP allowlist in Claude Desktop on 3P: can I list servers by name, or does it have to be URLs?**

It has to be URLs. The key `allowedPluginMcpServers` (version 2.2553.0 and later) names the remote MCP servers that user-installed and marketplace plugins can connect in a third-party deployment, and its entries take only one form:

```json
{"serverUrl": "https://*.example.com/*"}
```

`serverUrl` is the single child attribute of an entry. It is a required string that holds a URL pattern, and a plugin's remote server must match that pattern to be allowed. Use `*` as the wildcard, as the example does in both the host and the path.